**Q: I'm guessing DoorDash's experimental AI teams have backing from senior leadership. Is that how they get room to try things?**

Yes. Boris Cherny asked DoorDash co-founder Andy Fang how he staffs the small teams chartered to experiment with AI, and Fang answered that he wants them to feel safe experimenting and pushing. To that end he leans in directly himself, or asks executives from engineering or adjacent functions to do so. The result is executive, VP-level sponsorship on that particular workstream. The message to the team, as Fang described it, is that it has sponsorship from high-up leadership for whatever it needs to do to get unblocked.